**`mock_data/*.json` in the guided demo**

The `mock_data/*.json` files hold the fictional company data used by the guided demo in Anthropic's Agent SDK workshop (`anthropics/agent-sdk-workshop`), a Python exercise in which an agent prepares a company briefing. The learner does not edit them. Three companies are covered:

- Tinplate Merchant Systems, a mid-market fintech with high growth that is not yet profitable
- Bucklefern Commerce Holdings, a mature public company whose growth is slowing
- Ironvane Freight Systems, a supply chain software company with a recent leadership change